# Code review: a personal Claude Code safety setup

A developer wants Claude Code to check file edits and shell commands, block deletions, and tidy up when a session ends. The submitted configuration was added to `~/.claude.json` and contains two hook matchers, the fields that select which tools a hook applies to, and one deny rule:

```
Hook 1:     "matcher": ["Edit", "Write"]
Hook 2:     "matcher": "bash"
Deny rule:  Bash(rm *)
```

**Wrong file.** Claude Code uses `~/.claude.json` for app state and UI toggles and ignores permissions or hooks placed in it. Move `permissions`, `hooks`, and `env` to `~/.claude/settings.json`, which is a separate file despite the similar name.

**Hook 1.** A JSON array is not a valid `matcher`, so this hook will never fire. Join the names into one string with `|`.

**Hook 2.** Tool names are capitalized (`Bash`, `Edit`, `Write`, `Read`) and matching is case-sensitive, so `"bash"` matches no tool.

```
Hook 1:  "matcher": "Edit|Write"
Hook 2:  "matcher": "Bash"
```

**Deny rule.** `Bash(rm *)` covers less than its author expects. A Bash rule is compared with the literal command string, not with the executable that ends up running, so `/bin/rm` and `find -delete` both get past it. Blocking commands like those calls for a PreToolUse hook.

**Missing piece.** Nothing in the submission runs at the end of a session. Cleanup logic runs there only when a `SessionEnd` hook is configured, so add one in `settings.json`.